A running-coach app has two sorts of instructions for Claude. One never changes: be an encouraging coach. The other appears without warning, such as a note that the runner has just moved into a recovery week. The developer wonders whether both belong in the same spot.

The Claude API offers two places for operator instructions, meaning directions from the application rather than from the person chatting. The first is the top-level `system` parameter, which suits the fixed coaching persona. The second is a `{"role": "system", ...}` entry inside `messages`, called a mid-conversation system message, which is meant for instructions that arrive once the conversation is under way:

```python
{"role": "system", "content": "Recovery week started - suggest only easy runs."}
```

The second place is model-gated. It works only on models that support it, and other models answer with a 400 error. It also cannot be `messages[0]`.